In `tags.claude_apps`, the chat and session tag field of Claude Platform's Usage and Cost Analytics API (beta, header `analytics-usage-cost-2026-08-24`), a `null` value covers several kinds of usage and cost. One kind is usage from apps where members can't set tags. Another is usage that occurred in a project but has no project recorded. Both are expected, and they appear in the no-value rows even if the tag is required.